**Where the number for a Claude Enterprise deletion schedule should come from**

A company deciding how long its Claude conversations should be kept should look first to its existing data-governance policy covering that kind of content. The policy's owner signs off on the figure first, and only then is it entered. This order matters because the figure goes into Claude Enterprise's retention setting, which holds one value for the entire organization, with 30 days as the shortest custom window and no zero-retention option.